Someone who needs a spreadsheet, a presentation, or a Word doc can have Claude generate it, using Claude's ability to create and edit files. When the desired output is a chart, a diagram, or an interactive web app, the relevant Claude capability is visual and interactive content. Claude Enterprise administrators can manage visual content generation through dedicated admin controls.